**Which endpoint validates a vaulted OAuth credential for MCP?**

Validation has a dedicated endpoint in Claude Managed Agents (beta). Start from the path of the stored credential, `/v1/vaults/{vault_id}/credentials/{credential_id}`, where the vault is the Anthropic-managed store and the credential is one secret in it. Append `/mcp_oauth_validate` and send the request with `POST`. The endpoint is meant for MCP OAuth credentials, and its operation name is McpOauthValidate.